For a scheduled Claude task to run overnight while nobody is at a desk, an investment firm on an Enterprise plan has a setup step to complete. An owner enables the capability for whichever teams need it. The feature that the owner turns on is called cloud sessions, as Anthropic explains in Chapter 16 of its guide "The AI investment firm."